**I'm writing my first Claude Code marketplace and I'm not sure what goes in each plugin entry. Which fields matter?**

Three fields cover most entries in the `plugins` array of `marketplace.json`. The `name` is the identifier your users type before `@` when they install, as in `my-first-plugin@my-marketplace`. The `source` tells Claude Code where to fetch the plugin: a relative path string if the plugin lives inside the marketplace directory, or a source object if it lives outside. The `description` is the line people see beside the plugin when they browse your marketplace in `/plugin`. Every entry needs `name` and `source`.

```json
{
  "name": "my-first-plugin",
  "source": "./plugins/my-first-plugin",
  "description": "A greeting plugin to learn the basics"
}
```